**Monitoring a customer-managed key through webhooks**

Repeated refusals of a customer-managed encryption key by the customer's key management service became something Anthropic reported by webhook on November 16, 2026. A second notification followed when the key worked again. Both were event types of organization webhooks, a beta feature of Claude Platform. The refusal event was named `external_key.failed`, and the recovery event was named `external_key.recovered`.